Delivery Hero surveyed its CTO group and found a preference for Claude: nine votes went to the Claude setup and two to the next closest alternative. The Claude customer case study on the company says usage data confirmed the pattern. Across Delivery Hero's central engineering teams, Claude models accounted for roughly 95% of all requests made through LiteLLM, the proxy that the company put in front of Google Cloud to route engineers to AI models.